The JSONPath `{..env[?(@.name=="TUNNEL_TOKEN")].valueFrom.secretKeyRef.name}` extracts the name of the Secret behind each pod's `TUNNEL_TOKEN` variable. Use it after switching a Helm install of a Claude Enterprise MCP tunnel to a new connect token Secret:

```bash
kubectl -n mcp-tunnel get pods -l app.kubernetes.io/instance=mcp-tunnel,app.kubernetes.io/component=gateway \
  -o jsonpath='{..env[?(@.name=="TUNNEL_TOKEN")].valueFrom.secretKeyRef.name}'
```

Continue only if the output holds the new name and no other. An install with another name uses that name in place of `mcp-tunnel`.